Two access settings stop self-hosted Claude Managed Agents 0.20.0 from starting, so check both when upgrading from 0.17.0 or earlier. One is a publicly known credential, the sample server API key `<pick-a-strong-server-api-key>`, which needs a replacement. The other is universal administrator access, meaning `admin` assigned through `default_role` or through a group pattern like `*`. Restrict that role to groups you name. People moved to a lower role will see nothing beyond what they created themselves.